`npi_validate` is one of the three core tools in Claude's NPI Registry connector. It performs instant local validation of a National Provider Identifier (NPI), the 10-digit number assigned to US healthcare providers. The tool examines two things, the format of the number and its Luhn check digit, and it does so without making an API call.